Three times now, a developer at a landscape architecture studio has re-sent the request that makes their planting-schedule plugin's build the live one. Each call succeeds, and designers still don't have the plugin.

The Plugins API for Claude Enterprise organizations keeps two things separate. The served version decides which build members get, and installation settings decide who can use the plugin. Serving a version does not make it available to anyone. A plugin created through the API inherits its marketplace's default installation setting, which is `not_available` unless someone has set one.

To confirm, read the plugin's `organization_installation_preference` and `organization_installation_preference_inherited` fields, which show the organization-wide value and whether it comes from the marketplace default. To grant access, call `POST /v1/organizations/plugins/{plugin_id}/installation_settings/{target}` for the whole organization or for one group, using an Enterprise Admin API key with the `write:plugins` scope.